**Q: What is League's Swarm, and who supervises all those agents?**

Swarm is the healthcare software company League's own orchestration layer, built on Claude Code. League's engineers use it to run many agents in parallel, such as fifty at once on a single problem. Each agent takes a real piece of the build, writes the code, runs the tests and opens a pull request.

Jordan Christensen, League's SVP of Data and AI Engineering, said the human check comes at review time rather than while the agents run: "Nobody is watching them work, and nobody needs to, because none of it ships until an engineer reviews it and signs off." He named trust in Claude as the whole reason fifty agents can run at once on one problem.